**Connect token and certificate private key in an intruder's hands**

The connect token and a certificate's private key, both taken from the tunnel stack that an organization runs for a Claude Enterprise MCP tunnel, are together enough to impersonate that tunnel. An intruder who holds the two can run a proxy that Anthropic trusts, and can read the organization's requests through it. The compromise response answers this threat by shutting the tunnel down and replacing it.